To let a hiking-trail conditions bot on EKS call the Claude API without a key, a developer must tell Anthropic who signs the bot's tokens. The first guess is the company's homepage address, entered once for both production and staging.

Workload Identity Federation needs something more exact. A federation issuer (`fdis_...`) registers an OpenID Connect identity provider and has two settings. The issuer URL must be the exact `iss` claim value in the provider's JWTs, so the developer should read it from a token. An EKS cluster's value looks like `https://oidc.eks.us-west-2.amazonaws.com/id/EXAMPLE`, and the GitHub Actions value is `https://token.actions.githubusercontent.com`. The JWKS source tells Anthropic how to fetch the public keys that verify signatures.

Issuers are typically registered one per environment, so the production cluster and the staging cluster each get their own.